Text and tool calls remain in place when a conversation begun on Claude Fable 5.2 is handed to Claude Opus 5.5, and the call completes normally. One part of the history never reaches the new model, and you aren't charged for it. From that point on, Claude Opus 5.5 works without the reasoning that Claude Fable 5.2 had built up. Plan for the first turn after the handoff to be slower and more expensive. The missing part is Claude Fable 5.2's thinking blocks, which the API drops because Claude Opus 5.5 can't read them.